**Local session endpoints (Compliance API)**

List local sessions, Retrieve a local session and Retrieve local session messages are three endpoints in Anthropic's Compliance API:

```
GET /v1/compliance/apps/sessions/local
GET /v1/compliance/apps/sessions/local/{local_session_id}
GET /v1/compliance/apps/sessions/local/{local_session_id}/messages
```

The list covers local sessions across the organizations that the key may read. The second path retrieves a single local session. The third reads that session's transcript, which is ordered oldest-first by default.